# Contingency Work and the Case for Eve Legal

Most plaintiff law firms do not work on retainer. They typically take cases on contingency, meaning that payment arrives only when a case settles. Until that outcome, the firm itself absorbs every hour spent on manual casework.

Personal injury practice shows how large that burden can be. According to Anthropic's customer case study of Eve Legal, a single case file arrives as anywhere from 2,000 to 100,000 pages of unstructured records. A paralegal previously went through those pages line by line to assemble a medical chronology: the ledger of the client's injuries, the treatment timeline, what it cost, and what came after.

The case study draws two consequences from this labor. It puts a hard ceiling on a firm's caseload, and clients whose cases do not justify the hours often go unrepresented. In the study's account, software previously built for the industry typically concentrated on tracking the labor rather than performing it.

Eve Legal, usually called Eve, is a North American startup whose AI-native platform for plaintiff-side firms is built on the Claude Platform. CEO and Co-Founder Jay Madheswaran said the company was started to take on all of the heavy manual labor that the legal profession entails. "We went all-in on AI from the start," he said. In the arrangement he described, attorneys no longer ask how to work with AI on a task. They ask, "What work do I need to approve that Eve has already done for me?"

Roughly two years after launch, the case study counted over 1,700 firms running on the platform, and 500 of them had been added in the quarter when it was written.